**MCP tool search in Claude Code**

Tool search is the Claude Code feature that holds down the context used by Model Context Protocol (MCP) servers. It defers tool definitions until Claude needs them. At the start of a session, Claude Code loads just the tool names and each server's instructions, which means that connecting additional MCP servers has minimal effect on the context window. The feature isn't supported on Microsoft Foundry deployments hosted on Azure, where MCP tools load upfront.